**When both apps and folders are missing in Claude Duet for Mac**

Claude can normally work with allowed apps through computer use (in beta, off by default) and read files through folders, once the organization and the member have turned these on in Claude Duet for Mac. If both are unavailable to members of a Team organization, or an Enterprise organization in the private beta, one possible reason is that the organization blocks unattended use. That block takes away computer use and folders together, not just one of the two.